When Claude cannot work out whether a scientist does screening, drug discovery or bench research, it may miss the information that would help most. A self-description such as "I'm a biologist and my work focuses on cancer" creates that ambiguity, since "cancer" covers all three kinds of work. AI Fluency for Scientists (beta) on Claude Academy uses the sentence as its example of too little context, meaning too little for Claude to read before it replies.